**Why editing `.env` may not protect idle workspaces**

An edit to `.env` has no effect while the same variable is exported in the terminal, because the export takes precedence. That matters after restoring a self-hosted Claude Managed Agents database, when idle sessions can lose `/workspace` as sandboxes start unless retention is `0`. Record the exported value as your usual one, unset it, and write `0` into the starting release's files, adding the line if needed. The setting is `CMA_SANDBOX_WORKSPACE_KEEP` in `.env`, or `dispatcher.retentionDays` in each sandbox values file on Kubernetes.